Before asking Claude for generated artwork for a game's title screen, an indie developer wants samples of the written concepts that come ahead of the code. The algorithmic-art skill in Anthropic's anthropics/skills repository calls such a concept an algorithmic philosophy, a computational aesthetic movement that is then expressed in p5.js, and it gives five examples:

- "Organic Turbulence"
- "Quantum Harmonics"
- "Recursive Whispers"
- "Field Dynamics"
- "Stochastic Crystallization"

Each one pairs a brief statement of the philosophy with a short account of its algorithmic expression. The developer should not take their brevity as the target length. The skill adds a note after them: "These are condensed examples. The actual algorithmic philosophy should be 4-6 substantial paragraphs."